# How to clean up after the removals in Claude Code 2.1.359

Claude Code 2.1.359, dated January 5, 2027, removed three things and deprecated a sandbox setting. Confirm the installed version first, then work through the steps.

```bash
claude --version
```

1. **Delete the old effort variable.** `CLAUDE_CODE_ALWAYS_ENABLE_EFFORT` was removed, since effort had become on by default. If you use Opus 4.5 through Bedrock, Vertex AI or the gateway, set this instead:

   ```bash
   export CLAUDE_CODE_MODEL_CAPABILITIES=claude-opus-4-5=effort
   ```

2. **Uninstall the Documents plugin.** The plugin was retired, and this release dropped support for it. Claude Code stopped running its `doc_*` tools, so you can uninstall it.

3. **Extend your JA4 firewall rules.** A JA4 fingerprint identifies a client by its TLS handshake. The release took ML-DSA-44 out of handshakes with most non-Anthropic servers, so the fingerprint changed on those connections. Add the new fingerprint to the rules, and do not delete the old one.

4. **Move off the deprecated sandbox setting.** `sandbox.enableWeakerNetworkIsolation` was deprecated. Its replacement is the entry `com.apple.trustd.agent` in `sandbox.network.allowMachLookup`. This step is less urgent than the others because it was a deprecation and not a removal: in 2.1.359, a value of `true` still worked, and so did a managed `false`.